**Which Slack usage counts against a member's seat**

A member who talks to Claude in a Slack direct message or in the assistant panel is using their own seat, and the seat's limits apply to that activity. The capabilities Claude has in those conversations are the ones on the member's account. These rules are part of Claude Tag, in beta on Team and Enterprise plans, and they mean the Claude Tag balance is not charged for direct message or assistant panel use.